**A filter that hid the morning report**

Ben runs a small logistics company's agent, which answers dispatchers' questions and also produces a daily summary as a scheduled run that his application declares. To cut noise, he hid every result tagged as a task notification. The daily summary vanished too.

With the TypeScript Agent SDK, checking the `kind` of a result's `origin` on `SDKResultMessage` is the right first step: it separates results that answer your prompt from injected follow-ups, such as a turn for a finished background task, before you route or suppress them. But results of scheduled runs that an application declares also carry `kind: "task-notification"`. This filter is therefore too broad for Ben:

```typescript
// too broad when the app declares scheduled runs
if (message.type === "result" && message.origin?.kind === "task-notification") continue;
```

Because his application declares scheduled runs, Ben must not suppress results on `kind` alone.